Lucía, a solutions consultant, has finished the code for her notebook but is stuck on the opening cell. She asks what the first few lines have to contain.

The cookbook-audit skill in the anthropics/claude-cookbooks repository, which audits Anthropic Cookbook notebooks, makes the introduction a required part with set contents:

- A problem hook of 1-2 sentences: what problem is being solved.
- Why it matters, in 1-2 sentences.
- Learning objectives as 2-4 bullet points, introduced as "By the end of this cookbook, you'll be able to..." They use action verbs such as Build, Implement or Deploy, are specific about capabilities, and include context or constraints.
- Optionally, one sentence on broader applications.

Lucía writes two sentences on the problem, one on its importance, and three bullets that each begin with an action verb. She skips the optional sentence.